**Claude merged my two protein datasets and the result looks convincing. Can I take it as is?**

Check at least one known point first, since datasets can number positions differently. The hemoglobin exercise in AI Fluency for Scientists, a beta course on Claude Academy, shows why. After Claude places UniProt's beta chain variants on the Protein Data Bank structure, you find the sickle cell variant and click it. In the UniProt notes it sits at position 7, while in the structure it is position 6. Your job is to see whether Claude noticed the offset. Apply the same kind of spot check to your own merged data.